**We use AppLocker. I heard Anthropic has two signing certificates for Claude Desktop, so do I need two rules, or is a path rule easier?**

Use a publisher rule and skip the path rule. AppLocker publisher rules match on the publisher name, and Anthropic's listed signing certificates, one issued October 2025 and one issued October 2026, both carry the name `Anthropic, PBC`. Allowlisting that publisher therefore covers the Claude Desktop agent helper on Windows, the signed binary that runs chats, tasks, and Code sessions. A path rule is a poor fit, since the helper's path contains a `<build-id>` folder that differs between builds.